**Minimum `_meta` to get an MCP App listed on Claude's Artifacts page?**

Two values must be present on the tool that you mark as a global entry point, as it appears in your server's `tools/list` result. `_meta["openai/ui"].entrypoints` has to contain `{ "type": "global" }`, and `_meta.ui.resourceUri` has to point to a `ui://` resource, which supplies the app's view:

```json
{
  "name": "open_studio",
  "title": "Example Studio",
  "description": "Open Example Studio.",
  "inputSchema": { "type": "object" },
  "_meta": {
    "ui": { "resourceUri": "ui://example/home" },
    "openai/ui": { "entrypoints": [{ "type": "global" }] }
  }
}
```

If you also set `_meta.ui.visibility`, it must contain `model`. Correct metadata is necessary but not sufficient, because the connector, the user's account and the organization have conditions of their own.